**Scripting Claude's first moves in an empty session**

A developer maintaining a school timetable generator restarts Claude with no prior conversation whenever a session fills up. His opening message is only "continue the project," which says nothing about where to work, what to read, or what to check before adding features.

When Claude begins in a fresh context window, with none of the earlier conversation, Anthropic's guidance for current Claude models is to be prescriptive about how it starts. The suggested instructions are:

```text
Call pwd; you can only read and write files in this directory.
Review progress.txt, tests.json, and the git logs.
Manually run through a fundamental integration test before moving on to implementing new features.
```

The first line fixes the working directory. The second points Claude to progress notes, test status and commit history. The third has it exercise the timetable generator before building more.